**Six JSON fields for a manual STS token exchange**

Confirming by hand that an EC2 instance or other AWS workload can federate to the Claude API takes a token and a six-field body. From inside the workload, capture the token:

```bash
JWT=$(aws sts get-web-identity-token \
  --region us-east-1 \
  --audience "https://api.anthropic.com" \
  --signing-algorithm RS256 \
  --duration-seconds 300 \
  --query WebIdentityToken --output text)
```

The body contains `"grant_type": "urn:ietf:params:oauth:grant-type:jwt-bearer"`, `"assertion": "$JWT"`, `federation_rule_id`, `organization_id`, `service_account_id` and `workspace_id`. POST it as JSON with `curl` to the Workload Identity Federation exchange endpoint, `https://api.anthropic.com/v1/oauth/token`.